Progressive Disclosure is a best practice in the interactive-commands reference of the plugin-dev plugin's command-development skill (anthropics/claude-plugins-official): a Claude Code slash command starts simple and gets detailed only as needed. A first call to AskUserQuestion, the tool that presents questions with options, decides how much to ask afterwards. Quick applies defaults with minimal questions, Custom asks all available configuration questions, and Guided asks with extra explanation and provides recommendations along the way.

```markdown
Question: "How would you like to set up?"
Header: "Setup type"
Options:
  - Quick (Use recommended defaults)
  - Custom (Configure all options)
  - Guided (Step-by-step with explanations)
```